A developer in Osaka is preparing a recorded tutorial on Claude Code. He wants replies in Japanese, his account details off the screen, project-level control over which files the @ picker offers, and a different cap on how much of a file gets read.

Claude Code 2.1.0 added an option for each. The `language` setting configures Claude's response language:

```
language: "japanese"
```

The `IS_DEMO` environment variable hides email and organization from the UI, which the changelog calls useful for streaming or recording sessions. `respectGitignore` in `settings.json` gives per-project control over @-mention file picker behavior. Finally, the `CLAUDE_CODE_FILE_READ_MAX_OUTPUT_TOKENS` environment variable overrides the default file read token limit.